An events company labels each Claude project with the conference it supports, and Fatima's automation adds a new conference name whenever one is booked. After many bookings, a call fails with HTTP 400 and the code `too_many_listed_tag_values`.

Her automation uses the Add Project Tag Value endpoint of the Claude Admin API, which is in beta for eligible Claude Enterprise organizations and adds a value to a project tag key's list. This error appears when the tag key already holds the maximum number of active values on its list. Nothing is wrong with the conference name she sent.

The limit concerns active values, so the remedy is to archive some, and that is done in claude.ai's settings. Names of conferences that ended long ago are the obvious candidates. Once values have been archived there, Fatima sends the same `POST /v1/organizations/apps/project_tag_keys/{project_tag_key_id}/values` request again.